**SSH and WSL `.html` files shown as code in the Files pane**

When the Files pane in Claude Desktop displays an SSH or WSL `.html` file as code, one of two managed settings for Claude Code can explain it. From v7.37095.0 of 2026-11-24, the pane came under `disableBrowserExternalNavigation` and `disableRemotePreviewScripts`, and a value of `true` in just one was enough. An administrator creating a settings file for this keeps Desktop's policy by including the merge line:

```json
{
  "disableBrowserExternalNavigation": true,
  "parentSettingsBehavior": "merge"
}
```